**Checking where one Claude Code terminal session reports**

A help desk technician named Oluwaseun gets a ticket: one developer's Claude Code activity is missing from the company dashboards. The organization sets its collector in the Enterprise Admin Console, and he wants a quick look at that developer's session without digging through settings files.

On Claude Code v2.1.331 or later, he can ask the developer to run this command in the terminal session:

```
/status
```

A terminal session that gets its OpenTelemetry collector from the Enterprise Admin Console shows a **Telemetry** row, and the row lists that collector's host. If the row starts with `not sent to`, the session isn't exporting.

The row appears only for terminal sessions whose collector comes from the console. Oluwaseun therefore shouldn't expect to see it in a session that gets its collector another way.